An app built on the Zoom Meeting SDK for Windows may need full control over how a meeting looks: its layout, its window management and every UI element. That control is available without giving up the SDK's video drawing, because the SDK still renders video with Direct3D into a window the app supplies. The Zoom plugin for Claude documents this arrangement, which replaces the SDK's default meeting UI, under the name Custom UI mode.